Employees at an investment firm have been copying their Claude chats into documents and filing them by hand, and the records manager wants a dependable capture process instead. Global Relay uses the Claude Compliance API to capture Claude Enterprise conversations, files, artifacts, and projects in a compliant archive. The archive supports eDiscovery (finding electronic records for legal matters), supervision, and retention requirements under regulations such as SEC Rule 17a-4 and FINRA rules.

She needs the firm's Primary Owner first, as only the Primary Owner can enable the Compliance API, from Organization settings > API. Next comes an access key, which an Owner can create for their own organization only, and then the steps in the Global Relay setup guide. The integration concerns Claude Enterprise; for Claude Platform, the Compliance API doesn't provide prompts or model responses.